**Why a "launched" workflow may never have run (TypeScript Agent SDK)**

An application can see `status: "async_launched"` for a workflow script that never executes. This happens when the script fails its syntax check, and the sign of it is the `error` field of `WorkflowOutput`, the object returned by the `Workflow` tool in the TypeScript Agent SDK. Because the tool replies right after accepting the call and delivers the final result later as a task completion, code should read `error` before it assumes the run began.

```typescript
function report(output: WorkflowOutput) {
  if (output.error) {
    console.log("Run did not start:", output.error);
  } else {
    console.log("Launched task", output.taskId);
  }
}
```